**`openai/ui` entrypoints and `ui.resourceUri` in a tool's `_meta`**

Two values in a tool's `_meta`, as returned in the MCP server's `tools/list` result, are required before Claude lists that tool's MCP App on the Artifacts page. `_meta["openai/ui"].entrypoints` must contain `{ "type": "global" }`, which marks the tool as a global entry point that people can open without asking Claude. `_meta.ui.resourceUri` must point to a `ui://` resource, the app's view. The connector, account and organization have further conditions.

```json
"_meta": {
  "ui": { "resourceUri": "ui://example/home" },
  "openai/ui": { "entrypoints": [{ "type": "global" }] }
}
```